Alongside other Claude tools, the text editor tool accounts for only one share of a request's additional tokens. Version `text_editor_20250728`, which lets Claude view and edit text files, adds 974 input tokens on Claude 4.7 and later models and Claude Mythos Preview, or 745 on Claude 4.6 and earlier models. Those figures cover the text editor tool alone. A developer combining tools has to account for the additional token usage of every tool included in the request.